**The five-step renewal sequence for a setup-issued certificate**

The renewal sequence applies when the setup component issued a Claude Enterprise MCP tunnel's server certificate and it expired or didn't renew. Work in the cluster or on the first Docker Compose host:

1. Run setup again if its last run failed.
2. Run the renewal.
3. Run setup if the renewal log asks for it, then retry the renewal.
4. Put the new certificate in use.
5. Correct the daily renewal.